Rashid is building his company's own AI assistant platform. His team has written many packaged procedures for Claude, and his manager asks two questions: are these tied to one vendor, and could the in-house platform read the same format?

The procedures are skills, meaning folders of instructions, scripts, and resources, and their format is defined by the Agent Skills specification. That specification is published as an open standard at agentskills.io. Skills that the team creates are not locked to Claude, because the same skill format works across AI platforms and tools that adopt the standard. Portability depends on that adoption by the other platform or tool.

For the second question, a reference Python SDK is available to developers who implement skills support in their own platforms. Rashid can work from the specification at agentskills.io and that Python SDK when adding support.